Every time a team at his agency created a Slack channel, Marcus expected to rebuild Claude's access for it from scratch, copying the same list by hand.

Claude Tag makes that unnecessary, because bundles (sets of access for Claude) stack downward through three levels called scopes. Whatever applies at the **Slack** scope is the baseline that every channel receives. A workspace inherits that baseline and adds its workspace-level bundles. A channel receives the **Slack** baseline, its workspace's bundles, and any bundle added to the channel itself.

Marcus can therefore put the company-wide access at **Slack**, put the design team's tools on their workspace, and add a bundle to one private channel only when it needs more. A public channel with no bundle of its own gets the first two layers. The private channel gets all three. A channel in a different workspace with nothing extra gets only the baseline.